**Q: PHP SDK, Vertex US multi-region endpoint. Since when?**

Since version 0.10.0 of the Anthropic PHP SDK (anthropic-sdk-php), released on 2026-04-07. That release listed two features: support for the US multi-region endpoint on Vertex, and API support for the `claude-mythos-preview` model.

The Vertex client itself is older, having been added in 0.6.0 on 2026-02-19, so versions 0.6.0 through 0.9.0 had the client without US multi-region support. The Vertex EU region was a separate addition that followed in version 0.14.0 on 2026-04-10.